**Listing user profiles with a gcloud access token**

An access token printed by the `gcloud` command line can authenticate a request for Claude user profiles. The command below runs `gcloud auth application-default print-access-token` inline, sends the result as a bearer token, and places the Google Cloud project in the URL under the `global` location. It is the Google Cloud (Anthropic managed) version of the List User Profiles endpoint.

```bash
curl https://claude.googleapis.com/v1/projects/$ANTHROPIC_GOOGLE_CLOUD_PROJECT/locations/global/claudeOrganization/invoke/v1/user_profiles \
    -H 'anthropic-version: 2026-10-21' \
    -H "Authorization: Bearer $(gcloud auth application-default print-access-token)"
```